Priya, a senior product engineer, has sat through coding-tool demos where the presenter builds a small task list from scratch and clicks through one feature after another. Those demos told her little about her own job, which starts with unfamiliar code and an assigned piece of work.

The Virtual Claude Code Workshop, presented by Anthropic with Tenex, is set up differently. It shows Claude Code on a real codebase rather than a to-do app. The codebase is a fintech merchant console that attendees have never seen, so they begin as newcomers to it. The work comes from a real ticket, and the change is planned before a line of code gets written. All of this is shown as one continuous workday, not as a feature tour. For Priya, that means the session follows the order of her own work: unfamiliar code, a ticket, a plan, then the change.